Priya runs operations at a freight brokerage. Her developer has set up several agents in the company's workspace, and she wants to start one and talk to it from the Claude app she already keeps open, without a separate chat interface.

The quickstart "MCP server (TypeScript) × Claude Managed Agents" fits this. It lives at `managed-agents/mcp-server-typescript` in the anthropics/claude-quickstarts GitHub repository. Claude Managed Agents are agents that Anthropic runs for you, with server-side sessions, sandboxed tools and an event stream. The quickstart is a thin MCP (Model Context Protocol) server that wraps the Managed Agents Sessions API. Once it is connected, Claude Desktop, Claude Code or claude.ai can start the agents already in Priya's workspace and chat with them as if they were tools. Her developer installs it from that directory, and Priya keeps working in Claude Desktop.